**`sshHostAllowlist` with `sshHostCommands`**

`sshHostAllowlist` limits Claude Desktop's SSH sessions to approved hosts. If you set it and also deploy `sshHostCommands`, which creates remote machines with your tool, add a pattern that matches the hostname of every machine the command creates. To find the hostname, run this on a user's computer with a host that your command prints, and read the `hostname` line:

```bash
ssh -G <host>
```

Before Claude Desktop v18.35363.0, also add a pattern that matches the printed host, without `user@`.